**The `tool_result` block (Claude API, Python)**

A `tool_result` block returns a tool's output to Claude. In the Claude Cookbook notebook "Extended thinking with tool use" for Claude Sonnet 5.5, each one has three fields: `type` is `"tool_result"`, `tool_use_id` holds the `id` of the `tool_use` block (Claude's tool request) being answered, and `content` holds the output serialized with `json.dumps`.

```python
{
    "type": "tool_result",
    "tool_use_id": tool_use_block.id,
    "content": json.dumps(tool_result),
}
```

Here `tool_use_block` is the request taken from `response.content`, and `tool_result` is the value that the Python tool function returned.